`--max-cost-usd` is the `claude plugin eval` option to use as the cost ceiling for a Claude Code plugin eval suite. It is the better choice than setting tight per-run limits through a case's `max_turns` and `timeout_seconds`, which default to 10 turns and 300 seconds and should be raised for tasks that need more. Eval runs and judge-scored graders call the model with your credentials, and any cost the command reports is a list-price estimate of those calls.